**Since we moved the tunnel stack to a new network, the tunnel client gets `HTTP 403 Forbidden`. It's an MCP tunnel on Claude Enterprise. What would a move break?**

Go through each restriction that your organization uses, starting with these. If your organization has an IP allowlist, the new network's egress address may be missing from it, and an Owner (Owner or Primary Owner in claude.ai) needs to add it. If traffic leaves through a forward proxy, check two settings there: the proxy has to allow WebSocket upgrades, and any Tenant Restrictions list has to include the organization that the tunnel belongs to. Skip creating a new token, because it doesn't fix this error.